**Q: So I moved my memories from another assistant into Claude, and it knows my projects and coding tools but seems to have dropped my hobbies. I thought an import copies everything over. What happened?**

An import isn't guaranteed to keep everything. Claude's memory is designed to focus on work-related topics, to make Claude a more effective collaborator. As a result, Claude may not retain imported personal details unrelated to work. This holds in both the new and the legacy memory experiences. Imports are also experimental, so Claude may not always incorporate imported memories successfully.

To add a specific detail yourself, go to **Settings > Your Claude** and select "Manage" next to **Your memory**. New-experience users enter it in the "Tell Claude what to change or remove" box; legacy users add it as an edit.